**Skipping Microsoft Graph admin consent**

Microsoft Graph admin consent is the one-time tenant-wide grant that lets Claude for Outlook read mail and calendar data. When an organization skips it, people may meet one of three messages on the Claude setup screen: "Connect your mailbox", "Your admin needs to approve access", or "Couldn't connect to Microsoft Graph". Trying again from that screen may lead Microsoft to show its own window, which says "Need admin approval".